# Decision guide: one Claude conversation, several models, separate prompts

Some harnesses route a single Claude API conversation to more than one model, for instance a fallback when the primary is unavailable. When earlier `thinking` blocks are replayed, two checks apply. The *model check* asks whether the current model reads blocks from the model that wrote them. The *prefix check* asks whether the content before a block is unchanged.

**Does each model already have its own `system` or `tools`?**
Keep the last version each model was sent. This follows the general rule for running conversations: continue with the `system` and `tools` of the last successful request and save new versions for new conversations. Reverting to something older also invalidates the newest thinking, which came after the last version.

**Does one model run the prefix check on another model's blocks?**
The per-model arrangement still fails at that point. Set `prefix_mismatch_behavior` to `"drop_block"` on the requests going to the model that runs the check.

**Is thinking set to `adaptive`?**
- Yes: `"drop_block"` is available, so use it as above.
- No: `"drop_block"` requires `adaptive` thinking and is not an option. Give all models one shared `system` and `tools`, and delete all earlier thinking a single time.

**What do the entries mean after a switch?**
With the beta `thinking-binding-controls-2026-08-01`, responses include `input_transformations`. An entry of `model_binding_mismatch` following a model change comes from the model check. It is expected and is not billed. An entry of `prefix_binding_mismatch` comes from the prefix check, and only that kind indicates something to fix in the harness.